A business school student writing a case study needs an example of a company that began with one narrow tool and grew into something broader after watching how its users worked. Tidio fits that description. Founded in 2015, Tidio started as a live chat solution and evolved into a comprehensive customer service platform focused on e-commerce. According to Anthropic's customer story, as Tidio scaled it observed that support teams spent enormous time answering the same questions over and over. Repetition of that kind is the problem Tidio later addressed with Lyro, its AI agent powered by Anthropic's Claude. The student can trace the arc in three steps: a chat tool in 2015, a wider e-commerce support platform, and then automation aimed at recurring questions.